**Why a nested `src` folder is blocked but not allowed by the same Claude Code pattern**

Consider a project with `src/app.ts` at the top and a nested copy at `vendor/pkg/src/lib.js`. A pattern in a deny or ask rule can catch both files, while the identical pattern in an allow rule approves only the top-level one. Claude Code does this for relative patterns that have a single directory before `/**`: restrictive rules reach that directory name at any depth below the current directory, and allow rules stop at `<cwd>/src`. `Edit(src/**)` has this shape, and so does `Read(secrets/**)`.